**Backfill plan: labeling stored events with the policy that applied (Python)**

An archive holds months of Claude Managed Agents (beta) events as JSON, and each tool call needs a `policy` label. The permission check is recorded under all three policies (`auto`, `always_ask`, `always_allow`), on `agent.tool_use`, `agent.mcp_tool_use` and `agent.custom_tool_use` events alike, so the job covers all three event types.

Recent events are simple, because `evaluation.type` names the policy. It separates cases that share an outcome. An `"allow"` with `{"type": "always_allow"}` ran unchecked, while an `"allow"` with `{"type": "auto", "evaluated_permission": {"type": "allow"}}` passed the server's evaluation and has no `reason_code`. Likewise, an `"ask"` came from `{"type": "always_ask"}`, or from `auto` with `reason_code` `"indeterminate"` when the server reached no determination.

Events that predate the `evaluation` field need inference from the outcome:

```python
def policy_label(event: dict) -> str:
    evaluation = event.get("evaluation")
    if evaluation is not None:
        return evaluation["type"]  # keep unrecognized types as they are
    outcome = event.get("evaluated_permission")
    if outcome == "allow":
        return "always_allow"   # older event
    if outcome == "ask":
        return "always_ask"     # older event
    if outcome == "deny":
        return "none: tool not enabled"
    return "not recorded"
```

The `"deny"` branch covers calls to a tool that was not enabled in the session, where no policy was evaluated. The last branch exists for Amazon Bedrock. There, an `agent.custom_tool_use` event includes `evaluated_permission` only when one of the agent's custom tools sets a `permission_policy`, so the function reads the field with `get` and leaves those rows without a guessed policy.